Why might your own storage bucket still show **Active** in the Claude Console, with the same last-checked time as the day before, although it no longer works? Under the Enterprise Frontier Safeguards beta, Anthropic checks buckets that workspaces use once a day. Neither the status nor the last-checked time changes when that daily check is inconclusive, regardless of the bucket's real condition.